A developer at an online furniture store has a working prototype that sends support tickets to Claude and gets a category back. The support manager asks, "How will we know it's good enough to launch?" and nobody has an answer.

The missing step is defining success criteria. Before deploying Claude for ticket routing, the developer should agree with the support team on clear criteria, each with a measurable benchmark, threshold and goal.

These criteria fall into two groups. One group is standard when a large language model (LLM) does the routing: classification consistency, adaptation speed, multilingual handling, edge case handling, bias mitigation, prompt efficiency and explainability. The other group can be useful with or without an LLM, and includes routing accuracy, rerouting rate, customer satisfaction (CSAT) scores and cost per ticket. The furniture team can pick from both groups and write a number next to each choice.